A token that fails to refresh, a credential that hides another, or an unknown setting in a profile is reported by Anthropic's public beta Rust crate under the log target `anthropic::credentials`. Other notices use a different target. Deprecated models and thinking settings, lists that end early, and refusal fallbacks that fail or lack state arrive as `warn`. An invalid response field that did not fail the call arrives as `info`, and a missing tracer provider as `debug`. That second group belongs to the target named simply `anthropic`, like the crate.